Late on a Friday, mobile developer Fatima finds that her open pull request has collected a stack of review comments from Qodo. Copying each one from the browser, fixing it, committing and then writing up the changes would take the rest of her afternoon.

The qodo-pr-resolver skill, part of the Qodo Skills plugin for Claude Code, is built for this. It pulls Qodo review comments from open pull requests and lets the user fix the issues in one of two ways: interactively or in batch mode. It also provides automatic commits and PR summary comments, meaning summary comments on the pull request.

Fatima triggers the skill from her terminal by saying `resolve pr`, `qodo fix` or `fix qodo issues` while she is on the branch that has the open pull request.